**`claude-opus-4-8` and `claude-opus-5` as fallback targets**

`claude-opus-4-8` is a permitted fallback model for six requested models: Claude Fable 5.2, Claude Fable 5.1, Claude Fable 5, Claude Opus 5.6, Claude Opus 5.5 and Claude Opus 5. For Claude Opus 5 it is the sole option. `claude-opus-5` is permitted for five: Claude Fable 5.2, Claude Fable 5.1, Claude Fable 5, Claude Opus 5.6 and Claude Opus 5.5. A permitted model can appear in a `fallbacks` list or receive a retry that redeems fallback credit.